**Everything I ship ends up in Inter with the same card layout. Is there wording I can paste so Claude Opus 4.8 avoids that template feel?**

Yes. This compact block targets the generic aesthetic that users call "AI slop":

```text
<frontend_aesthetics>
NEVER use generic AI-generated aesthetics like overused font families (Inter, Roboto, Arial, system fonts), cliched color schemes (particularly purple gradients on white or dark backgrounds), predictable layouts and component patterns, and cookie-cutter design that lacks context-specific character. Use unique fonts, cohesive colors and themes, and animations for effects and micro-interactions.
</frontend_aesthetics>
```

It rules out overused fonts, cliched palettes and predictable layouts, then says what to do in their place. On Claude Opus 4.8 it works well alongside the two techniques for design variety: giving a concrete visual spec, or asking the model to propose directions before it builds.